**Configuring the Microsoft 365 connector on the Config page (Claude for Government)**

The Microsoft 365 entry under Integrations on the Claude for Government Config page is where the Microsoft 365 connector is configured. An administrator expands it and pastes in the tenant ID and client ID supplied by the Microsoft Entra administrator. The Azure cloud setting should remain on Commercial, except when the agency's Microsoft tenant is in GCC High or DoD. Before saving, the administrator checks that Access matches the permissions approved in Entra.